How a trial checks that participants follow their assigned intervention depends on what the intervention is. A device can be followed through interrogation where that applies, a device diary and follow-up assessments; an infusion or injection through direct observation in clinic and infusion logs; and an oral drug through pill counts, a daily diary and dispensing records. These pairings, along with pharmacy records review and IWRS (Interactive Web Response System) tracking, are what Claude is told to put in Section 6.5, Study Intervention Compliance (target 30 lines). The instruction sits in Step 3, `references/03-protocol-intervention.md`, of the clinical-trial-protocol skill in Anthropic's anthropics/healthcare GitHub repository.